Every quarter an esports league swaps the login that Claude uses from Slack to reach its scheduling service, and at season's end it retires the tournament channels. A developer does both by hand and wants a script.

Claude Tag is Claude working as a teammate in Slack, and a Bundle is a named set of access that Claude can use in a channel or workspace. Through the Claude Tag API, an Enterprise Admin API key with `write:claude_tag` can change a Bundle's credentials, domains, plugins, repositories, and instructions. It can also attach and detach Bundles, set up and remove channels, and change settings. That covers the quarterly credential swap and the end-of-season removal of channels.

The write scope doesn't cover read endpoints, so a script that inspects Bundles first also needs `read:claude_tag`. The primary owner must select both scopes.